**Q: No MCP server exists for the service I need, so the agent will use the vendor's SDK directly. Can it authenticate without the key being readable in the sandbox?**

Yes, if the SDK authenticates through an environment variable. Claude Managed Agents vaults (beta) have an `environment_variable` credential type for CLIs, SDKs and direct API calls. It is keyed by `secret_name`, the variable's name, such as `NOTION_API_KEY`. The sandbox holds only an opaque placeholder, and the real secret replaces it at egress, when the agent's outbound request leaves. The agent never sees the value.

Two limits apply. The mechanism works for clients that send the secret verbatim in an outbound request, so check that your client is eligible before configuring the credential. It is also not yet supported with self-hosted sandboxes.